On Monday morning, the operations lead at a small architecture practice wants to look over last week before the partners meet. He needs to see which hours were recorded, which jobs are open, what work items sit under them and which bills exist. All of that lives in the firm's Harvest account.

The Harvest plugin for Claude, listed in the Claude marketplace, lets him review four kinds of records from inside Claude: time entries, projects, tasks and invoices. The condition is that his Harvest account already has access to them, because the plugin works within that existing access. Its listed tools include one for each kind of record: `list_time_entries`, `list_projects`, `list_tasks` and `list_invoices`. He can start with a plain request such as the listing's example, "what did I work on this week".